`Configs`, `Name`, `Type` and `PermissionPolicy` are the C# and Go SDK spellings of the toolset configuration fields in Claude Managed Agents (beta). They correspond to `configs` (the array of per-tool settings), `name` (the built-in tool that an entry applies to), `type` (the optional field with the same value as the name) and `permission_policy` (how the tool's calls are handled). The Java and PHP SDKs spell that last field `permissionPolicy`.